**I want our logs to group Claude API failures by kind instead of dumping stack traces. Which exception do I catch in Java, and does it carry a label?**

Catch `AnthropicServiceException` from `com.anthropic.errors`. In the Claude Java SDK it exposes `.errorType()`, intended for programmatic error classification, with values such as `RATE_LIMIT_ERROR` and `OVERLOADED_ERROR`.

```java
import com.anthropic.errors.AnthropicServiceException;

try {
    client.messages().create(params);
} catch (AnthropicServiceException e) {
    e.errorType().ifPresent(type ->
        System.out.println("Error type: " + type));
}
```

The method returns `Optional<ErrorType>`, not a plain `ErrorType`, which is why the example unwraps it with `.ifPresent(...)`. Use the unwrapped value as your grouping key, and give your logging a separate bucket for the case where the `Optional` is empty.